**Q: For the Claude API's Get User call, do I pass the member's email as a query string, like `?email=jane@...`? That's how I assumed it worked.**

No, the lookup goes by ID, and the ID belongs in the URL path. Get User, one of the Claude API's beta organization endpoints, has the form `GET /v1/organizations/users/{user_id}`. Its one path parameter is `user_id`, a string containing the ID of the User you want to retrieve. A path parameter is a value written directly into the URL, so for the example ID `user_01WxYzAbCdEfGhJkMnPqRsTu` the request line becomes:

```
GET /v1/organizations/users/user_01WxYzAbCdEfGhJkMnPqRsTu
```

An `email` field does appear in the example response, alongside the member's name and role.